A developer uploads a custom Skill through the Claude API, then looks for it on claude.ai or in Claude Code and finds nothing. That is expected behavior, and it works the same in the other direction. The Skill has to be uploaded and managed separately in every place where it is needed. The reason is a cross-surface limit of Agent Skills: custom Skills are not synchronized between surfaces.